**One policy, two audiences**

Board members and website visitors can be given different versions of the same AI policy. A nonprofit might want the full text as a polished, board-ready Word file and a simpler edition in Markdown (md), a plain-text format, for its website. To request both, the user names the formats directly in the prompt to Claude, as the sample request in Claude Academy's AI policy use case does.